**Q: I run learning and development and I'm new to Claude. What did the training program for the Advantage Solutions pilot cover?**

The curriculum had three levels, and Tenex, an AI transformation firm working with Advantage Solutions, helped design it:

- The 101 level was an orientation on chat.
- The 201 level was a module on Claude Cowork for multi-source workflows. Cowork gives Claude access to local files and lets it complete tasks autonomously, for non-technical knowledge work.
- The 301 level was a module on Claude Code.

This curriculum served the company's Claude pilot, which launched with 150 people. Advantage Solutions is a North American provider of retail solutions for consumer packaged goods brands and retailers.